**Q: My Claude Agent SDK agent runs for a long time. What happens when the conversation gets too big? Does it just fail?**

The Agent SDK compacts the conversation for you. As the conversation approaches the auto-compact window, the SDK summarizes older history to free up space, and it keeps your most recent exchanges and key decisions intact.

You can see when this happens by watching the message stream for a message with `type: "system"` and `subtype: "compact_boundary"`. The class differs by language. In the Python SDK it arrives as a `SystemMessage`. In the TypeScript SDK it has a type of its own, `SDKCompactBoundaryMessage`, so TypeScript code should look for that separate type when it logs or reacts to a compaction.